**`fetch_image` in the TypeScript Claude Agent SDK**

This `fetch_image` example uses the `tool()` helper to define a custom tool that gives Claude an image from a URL. The handler fetches the address, reads the body into a `Buffer`, and takes the MIME type from the `content-type` header, falling back to `image/png`. It returns an image block whose `data` is `buffer.toString("base64")`.

```typescript
import { tool } from "@anthropic-ai/claude-agent-sdk";
import { z } from "zod";

tool(
  "fetch_image",
  "Fetch an image from a URL and return it to Claude",
  { url: z.string().url() },
  async (args) => {
    const response = await fetch(args.url);
    const buffer = Buffer.from(await response.arrayBuffer());
    const mimeType = response.headers.get("content-type") ?? "image/png";

    return {
      content: [{ type: "image", data: buffer.toString("base64"), mimeType }]
    };
  }
);
```